# Troubleshooting: Dictation Is Set to the Wrong Language in Claude for iOS or Android

**Symptom:** You want to dictate (speak a prompt so that it is converted to text) in one language, but the app's dictation setting is a different one.

**Background:** The Claude mobile app has you select a preferred language the first time you dictate. That selection can be changed afterward in Settings.

**Fix:**

1. Open the side menu.
2. Tap the gear, or your initials or photo, to reach Settings.
3. Tap "Voice and dictation."
4. Under Dictation, tap "Language."
5. Choose the language you prefer.

**Check that your language is supported.** Dictation is currently available in Amharic, Arabic, Armenian, Assamese, Belarusian, Bengali, Bosnian, Bulgarian, Cantonese, Catalan, Chinese (Mandarin), Croatian, Czech, Danish, Dutch, English, Estonian, Finnish, French, Galician, German, Greek, Gujarati, Hebrew, Hindi, Hungarian, Indonesian, Italian, Japanese, Kannada, Kazakh, Korean, Latvian, Lithuanian, Macedonian, Malay, Malayalam, Marathi, Norwegian, Persian, Polish, Portuguese, Punjabi, Romanian, Russian, Serbian, Slovak, Slovenian, Spanish, Swahili, Swedish, Tagalog, Tamil, Telugu, Thai, Turkish, Ukrainian, Urdu, Uzbek, and Vietnamese. All of these except English are in beta.

**Related question: "Why was I asked how my dictation went?"** That request is expected behavior. Anthropic may ask how it went after a person dictates in some languages.